# House rules for agents built on the streaming Python tool runner

These rules apply to code that drives Claude through the tool runner of the Anthropic Python SDK, the beta helper that executes our Python functions when Claude asks for a tool.

**Rule 1. Turn streaming on in both places.** The runner is created with `client.beta.messages.tool_runner(..., stream=True)`. Each tool is declared with `@beta_tool(eager_input_streaming=True)`, which makes its input stream as Claude produces it.

**Rule 2. Record first, decide second.** When a service keeps its own copy of the conversation, it takes the assistant turn from `stream.get_final_message()`, appends it, and only afterwards reads `stop_reason`. Two values let the run go on: `tool_use` and `pause_turn`. Every other value ends processing right there.

**Rule 3. Treat `runner.generate_tool_call_response()` as an action.** It does not merely read a result. It executes the tools, so a file gets written or a command gets run. The call belongs below the `stop_reason` check and is forbidden for a turn that ended for any other reason.

Rejected in review:

```python
message = stream.get_final_message()
results = runner.generate_tool_call_response()  # tools already ran
if message.stop_reason not in ("tool_use", "pause_turn"):
    break
```

Accepted:

```python
message = stream.get_final_message()
history.append({"role": "assistant", "content": message.content})
if message.stop_reason not in ("tool_use", "pause_turn"):
    break
results = runner.generate_tool_call_response()
if results is not None:
    history.append(results)
```

**Rule 4. Confine file paths inside the tool.** An input that conforms to its schema may still name an unsafe location, since checking a schema is a different job from checking a path. A `path` argument comes from the model and is untrusted, so the function restricts it to a project root before it writes anything.